**Timeline of a web Zoom Video SDK session**

The Zoom plugin for Claude, a partner-built plugin in Anthropic's knowledge-work-plugins repository, lays out the life of a browser session in its Session Join Pattern. The stages come in this order.

*Setup and entry.* Six numbered steps open the session:

1. `ZoomVideo.createClient()` creates the client.
2. `client.init()` initializes it.
3. `client.join()` joins the session.
4. `client.getMediaStream()` returns the stream, the object used for video and audio, and is called only after joining.
5. Event listeners are set up.
6. `client.getCurrentUserInfo()` reads the current user.

*Media.* Once joined, the app awaits `stream.startVideo()`, attaches its own picture with `stream.attachVideo(currentUser.userId, VideoQuality.Video_360P)` and appends the element that comes back. It then awaits `stream.startAudio()`. Each of the two has its own try/catch block, so audio is still started when video fails.

*Catching up.* People who joined earlier are rendered next. After a 500 ms pause that lets all participants load, the code goes through `client.getAllUser()` and calls `stream.attachVideo()` for each user whose `bVideoOn` is true, skipping the current user's own `userId`.

*Exit.* The call `await client.leave(end)` leaves the session. The example defaults `end` to `false`; a value of `true` ends the session for everyone and is available only to the host. A cleanup function runs afterwards, setting the stream to null, and its comment says to remove event listeners and clear the UI.